Coaches on a marathon-training platform can browse what the agent has remembered about each runner, including earlier revisions of a note. Only head coaches may correct a note or redact an old revision. On Claude Platform on AWS, these notes are memories in a Claude Managed Agents memory store, and their revisions are memory versions. Two IAM actions split the access.

`GetMemoryStore` covers reading: `GET /v1/memory_stores/{id}/memories`, `/memories/{id}`, `/memory_versions` and `/memory_versions/{id}`.

`UpdateMemoryStore` covers every change:

```text
POST   /v1/memory_stores/{id}/memories
POST   /v1/memory_stores/{id}/memories/{id}
DELETE /v1/memory_stores/{id}/memories/{id}
POST   /v1/memory_stores/{id}/memory_versions/{id}/redact
```

The coaches' backend role gets `aws-external-anthropic:GetMemoryStore`, and the head coaches' role adds `aws-external-anthropic:UpdateMemoryStore`. Creating a memory does not use `CreateMemoryStore`, and deleting one does not use `DeleteMemoryStore`, since those actions apply to the store itself.